**Questions and answers: tools in MCP Sampling**

Sampling is the Model Context Protocol (MCP) feature that lets a server request a language model generation from the client's LLM. These answers apply to protocol version `2026-07-28`, which deprecates it.

**Can the LLM call tools while it is being sampled?**
Yes, provided the client has declared the `sampling.tools` capability. The server puts a `tools` array in its sampling request and may add a `toolChoice` configuration. The model can then call the designated tools, receive their results and continue the conversation, all in one sampling request flow.

**Is `toolChoice` required whenever `tools` is present?**
No. It is optional.

**Must those tools be ones the server has registered?**
They need not be. Definitions in the `tools` array are scoped to the sampling request that carries them and do not have to correspond to registered tools.

**Does such a loop run without the user?**
It is not meant to. For trust, safety and security, a human with the ability to deny sampling requests SHOULD always be in the loop. The application SHOULD offer UI that makes review easy and intuitive, SHOULD let the user see and edit a prompt before it is sent, and SHOULD show the generated response for review before it is delivered.

**Is this a good base for a new agentic server?**
No. Because Sampling is deprecated, new implementations SHOULD NOT adopt it, with or without tools. Implementations that already depend on it SHOULD migrate to direct integration with LLM provider APIs.